A QA engineer publishes a report plugin that works only when the `test-runner` plugin is switched on. His README says so in bold, and teammates keep missing the line.

Claude Code gives this requirement a proper home. In `marketplace.json`, the file that defines a plugin marketplace, a plugin entry can include a `dependencies` array listing plugins that must be enabled for this one to work. An item takes one of three forms: `"name"`, `"name@marketplace"`, or an object.

```json
{
  "name": "test-report",
  "source": "./plugins/test-report",
  "dependencies": ["test-runner", "charts@viz-tools"]
}
```

The first item uses a plain plugin name, and the second adds the marketplace after `@`. For plugins from another marketplace such as `viz-tools`, the top-level `allowCrossMarketplaceDependenciesOn` array lists the marketplace names whose plugins may be installed as dependencies.